# Troubleshooting: Remote Control won't start in an untrusted directory

**Applies to:** Claude Code's Remote Control server mode, started with `claude remote-control` or the alias `claude rc`. Workspace trust is the approval you give a directory by accepting the workspace trust dialog when you run `claude` there.

**Symptom: the generic trust error**

```text
Error: Workspace not trusted. Please run `claude` in /Users/you/project first to review and accept the workspace trust dialog.
```

The directory isn't trusted, and the command couldn't ask you about it. One cause is that standard input or standard output is redirected or piped and so isn't a terminal. The exit code is 1. Open a terminal in that directory, run `claude`, accept the dialog, and repeat your original command.

**Symptom: `Error: Workspace not trusted.` with a complaint about the terminal**

Two variants appear when the window is too small to show what trusting the directory turns on, or when the terminal didn't report its size. Make the window larger or move to a normal terminal window, then run `claude rc` again.

**Symptom: the message says the path is your home directory**

For security, the trust dialog never saves trust for the home directory, so accepting it there can't satisfy this check. Change to a project directory, run `claude` in it once to accept the dialog, and start Remote Control from that directory.

**Symptom: `Remote Control did not start`, naming the directory**

You saw the `Trust <directory>?` question and either typed `n` or pressed Enter. Both count as declining, and the command exits with code 1. Running `claude rc` again brings the question back so that you can answer `y`.